**Acting before the tab is ready**

Claude opens new tabs for browser tasks when Claude Code is connected to Chrome, and it sometimes attempts an action before a tab is ready for it. Telling Claude to open a fresh tab and repeat the step clears the problem. In Claude Code's Chrome integration, this timing issue is reported with the message "No tab available".